**The PHP SDK seems to have two ways to retry a Claude refusal on another model. Which do I pick?**

Let the provider decide. If it supports server-side fallbacks, use the beta `fallbacks` parameter on `$client->beta->messages->create()`, along with the beta header `server-side-fallback-2026-07-01`, and the server handles the switch. If it doesn't, the Anthropic PHP SDK's `RefusalFallbackMiddleware` does the job from the client side: it retries refused `->beta->messages` calls on the fallback model that you configure. One exception applies. `MantleClient` for Amazon Bedrock and `Foundry\Client` for Microsoft Foundry have no `->beta` through at least SDK version 1.22.0, so on those two clients you write the retry yourself.